**`@` session mentions in Claude Code**

An `@` session mention names the target of a cross-session message, the text Claude sends from one Claude Code session to another. Type `@` and the first letters of the session's name, then pick it from the typeahead. Claude Code inserts the mention and tells Claude which session it refers to, so Claude can message that session without listing your sessions first.

```text
Let @api-worker know the schema migration finished
```

Mentions require Claude Code v2.1.232 or later; cross-session messaging itself needs v2.1.234 or later on native Windows.